An estimator learns that the shop's hourly labour cost went up this quarter and wants future quotes to reflect it. He uses the Claude for Manufacturing plugin and does not know which part of it handles the change.

Saying "update our labour rate" is enough. That phrase is one of the triggers for the plugin's `onboarding` skill, which runs on a first session and also whenever the plant's configuration needs revisiting. Other phrases that call it include "set us up," "get started," "configure the plugin," "which of our systems can you reach," "here are our documents," "our shifts changed," "we added a plant," "change our margin" and "reconfigure." Onboarding is therefore both the first-run setup and the place to return to when rates, margins, shifts or sites change, because the plugin keeps its configurable values there.